**Finding which telemetry destinations cover a workspace in the Claude API**

To see which of an organization's telemetry destinations (the OpenTelemetry destinations registered with the Claude API) cover particular workspaces, a caller can ask the list operation to return only those. That restriction is optional, so the same operation also serves to see the organization's destinations in general, with the newest one at the top. The request is List Telemetry Destinations:

```
GET /v1/organizations/telemetry_destinations
```